**Data residency on Google Cloud's Agent Platform and Amazon Bedrock**

Data residency for Claude Desktop on third-party (3P), the mode that routes inference through a provider you configure, depends on three things when the provider is Google Cloud's Agent Platform or Amazon Bedrock:

1. The cloud region you select for inference matters, along with the prefix of the inference profile on Amazon Bedrock.
2. The physical location of the user's device matters, because conversations are persisted there.
3. The physical location of any SSH remote session host matters, because it sends that session's inference requests and stores its conversation.